**Odd one: listing local sessions in the Compliance API works, but fetching transcripts gives 503. We encrypt with our own key. Related?**

It could be. In Claude Enterprise organizations that use customer-managed encryption keys, transcripts of local sessions (sessions on users' machines) are encrypted under that key and normally returned as usual. While the key cannot be used, for example because it was disabled, revoked, or cannot be reached, `GET /v1/compliance/apps/sessions/local/{session_id}/messages` returns 503 Service Unavailable for the affected pages instead of transcript content.

Listing sessions and retrieving session metadata are unaffected, which matches your symptoms. The affected messages are never reported as `not_captured`. Check the key's state, keeping in mind that these endpoints also return 503 when captured content is temporarily unavailable.